**Which workspace is an API key tied to?**

A call to `GET /v1/organizations/api_keys/{api_key_id}` with an Admin API key can show the workspace linked to a Claude API key. Anthropic's example 200 response gives the workspace ID `wrkspc_01AbCdEfGhJkLmNpQrStUvWx` under `workspace_id`, next to `"type": "workspace"`. Both values are nested inside one object of the Admin API's Retrieve API Key response, and that object is called `scope`.